The Zoom Meeting SDK is the choice for joining existing Zoom meetings and for transcription bots, according to the meeting-bots guide in the partner-built Zoom plugin (GitHub repository anthropics/knowledge-work-plugins). The same guide reserves the Zoom Video SDK for two other situations: custom video sessions that you control, and BYOS recording.